Noor built an integration that lets Claude Code work with her clinic-scheduling product. Testers say it goes unused unless they name it explicitly, and she realizes the integration never says what it is for.

Her integration is a Model Context Protocol (MCP) server, and the part to fill in is the server instructions field. With MCP tool search enabled, Claude Code defers tool definitions and loads only tool names and server instructions at session start. The instructions help Claude understand when to search for the server's tools, similar to how skills work.

Noor should write clear, descriptive instructions covering three things:

* The category of tasks the tools handle
* When Claude should search for the tools
* The key capabilities the server provides

Claude Code cuts server instructions at 4,096 characters by default (2,048 before v2.1.296), so critical details go near the start.